**Q: Is there somewhere to put notes about a document so Claude takes them into account but never cites them?**

Use the document's `context` field. In the Claude API citations feature, supported on all current Claude models, `context` carries additional information about a document. Claude can use it when generating its response, but its content is not available for citation. In Python:

```python
document = {
    "type": "document",
    "source": {"type": "text", "media_type": "text/plain", "data": article_text},
    "title": "Loyalty Program Details",
    "context": "This article has not been updated in 12 months.",
    "citations": {"enabled": True},
}
```

Here `article_text` is the string you want to be citable. The rule works in both directions: anything you expect to see in a citation belongs in `source`, not in `context`.